A furniture retailer's analyst bot asks Claude Opus 5.6 for top customers, and the reply stops halfway with a request to run a query. The developer sends back only the rows, and wonders how Claude's script should continue.

The bot uses programmatic tool calling on the Claude API, where Claude writes code that calls your tools inside a code execution container (tool version `code_execution_20260120` or later). To resume that code, make a new Messages request holding the whole conversation: the original question, the assistant turn with its `text`, `server_tool_use` and `tool_use` blocks (`caller` included), and a user message carrying the result. In Python:

```python
messages = [
    {"role": "user", "content": "Identify our top 5 customers by revenue"},
    {"role": "assistant", "content": [
        {"type": "text", "text": "I'll query the purchase history."},
        {"type": "server_tool_use", "id": "srvtoolu_abc123",
         "name": "code_execution", "input": {"code": "..."}},
        {"type": "tool_use", "id": "toolu_def456", "name": "query_database",
         "input": {"sql": "<sql>"},
         "caller": {"type": "code_execution_20260120",
                    "tool_id": "srvtoolu_abc123"}},
    ]},
    {"role": "user", "content": [
        {"type": "tool_result", "tool_use_id": "toolu_def456",
         "content": '[{"customer_id": "C1", "revenue": 45000}]'},
    ]},
]
```

Send this with the paused response's container ID and the original tools.